A publisher's translation tool sends entire book chapters to Claude through the Anthropic SDK, waiting for each reply in one piece. The developer plans to write his own guard that checks whether a call is likely to run too long for a single non-streamed connection.

The Anthropic SDK already performs such a check. It validates that non-streaming Messages API requests are not expected to exceed a 10-minute timeout. A non-streaming request is one in which the reply comes back whole and not as a series of events.

For chapters that need a large `max_tokens` value, he should use the streaming Messages API or the Message Batches API. If the tool only needs the finished translation, the SDK can consume the stream for him. In Python, opening `client.messages.stream(...)` and calling `stream.get_final_message()` returns the complete `Message` object, identical to what a non-streaming call returns.